**First steps for "another Claude Code process is refreshing it"**

The Claude Code error `Could not refresh your login because another Claude Code process is refreshing it (or exited mid-refresh)` calls for patience first. Try again in a minute: if another process completes the refresh of your saved claude.ai login first, your session uses the renewed login. When the message keeps returning, close other Claude Code windows and processes and then retry.